**Q: A micro-cap token in one of our wallets doesn't show up anywhere in the TRES vs DeBank report. Am I right that the skill drops very cheap tokens on purpose?**

A: Yes. The `tres-asset-balance-validation` skill in the TRES Finance plugin for Claude Code applies a price filter: tokens with `price < $0.01` are excluded from all of its reports. That covers tokens with a zero price, tokens whose price is null, and micro-cap tokens priced under one cent. Because the exclusion applies to all reports, such a token is absent from both the HTML and the PDF version. The price filter is also one of the topics explained in the report's Notes & Caveats section.